If every citation in a study document is tagged `[verify]` and the reviewer note at the top says sources weren't verified, that is how the claude-for-legal law-student plugin from Anthropic behaves with no legal research tool connected. Nothing stops working in that state; more of the checking simply falls to the student. Since the citation guardrails rely on such a tool, the plugin's README recommends making that connection the first step.